Where a system prompt for Claude goes depends on which Anthropic API receives the request, according to evaluation answers in the Claude Cookbook's retrieval augmented generation guide of July 2, 2024. If the instructions sit inside the prompt text, before the first `\n\nHuman:` turn, the request follows the Text Completions API convention:

```
"Answer in French.\n\nHuman: What time is it?\n\nAssistant:"
```

If the same instruction, "Answer in French.", is passed in a request parameter named `system`, the request follows the Messages API convention.